**`!effort` in Claude Tag on Slack**

`!effort` is the Claude Tag control for how hard Claude works in a Slack thread. It was added in the Claude Code 2.1.352 release on December 17, 2026. You mention Claude with `!effort` followed by a level, and the setting applies to that thread. One valid level is `xhigh`:

```
!effort xhigh
```